**Is the model ID the same on every platform?**

*I thought anything hosted on AWS needed `anthropic.` in front of the model name. I'm porting a token count request, so should I add it for both AWS options?*

Add the prefix only for Amazon Bedrock. In `count_tokens` requests, which count a Message's tokens without creating it, the `model` value depends on the platform:

| Platform | `model` value |
|---|---|
| Amazon Bedrock | `anthropic.claude-opus-5-5` |
| Claude Platform on AWS | `claude-opus-5-5` |
| Claude API | `claude-opus-5-5` |

Claude Platform on AWS takes the plain ID, exactly as the Claude API does. A request body moved from the Claude API to Claude Platform on AWS keeps its `model` value, while one moved to Amazon Bedrock changes it to the prefixed form.